**Q: My handler returns a Python dict. How should I package it for Claude?**

Serialize it with `json.dumps`, put the resulting string in the `content` field of a `tool_result` block, and place that block in the `content` array of a message whose role is `"user"`. Anthropic's tool use tutorial for the Claude API handles its calendar result this way. Note that `content` appears at two levels: the message's `content` is a list of blocks, while the block's `content` is the serialized output. In the code below, `tool_use` is the block in which Claude requested the call, and its `id` supplies `tool_use_id`.

```python
import json

result = {"event_id": "evt_123", "status": "created"}

result_message = {
    "role": "user",
    "content": [
        {
            "type": "tool_result",
            "tool_use_id": tool_use.id,
            "content": json.dumps(result),
        }
    ],
}
```